Turning a signed assertion into a model gateway token takes at least an endpoint and a grant type on a self-hosted Claude Managed Agents server with `inference.credentials.supplier: oauth_exchange`. Give the endpoint in `inference.credentials.exchange.token_url` and the grant, such as `urn:ietf:params:oauth:grant-type:jwt-bearer`, in `inference.credentials.exchange.grant_type`. Everything else about scopes and encoding is your choice. The server sends a `form`-encoded request unless `inference.credentials.exchange.encoding` says `multipart`. When you want particular scopes, list them in one string with spaces between them in `inference.credentials.exchange.scope`, which has no default.